**Found an `anthropic_access` entry in our Compliance API Activity Feed. What does it mean?**

It means that an Anthropic employee viewed some of your organization's retained covered content. The entry comes from Access Transparency, the feature that keeps an audit record of human access to your data by Anthropic personnel. While Access Transparency is enabled, every such human view writes one of these activities to your Compliance API Activity Feed. "Covered content" here is prompt and response content sent through the Claude Messages API or Claude Code sessions, subject to the feature's eligibility limits and exclusions. Anthropic's automated processing doesn't produce this activity type, so the entry reflects a person looking at the content.